**What timestamp do I save between runs of a Claude Academy sync, and can I trust the delta?**

Save the largest `updated_at` you've read (`UpdatedAt` in C# and Go, `updatedAt()` in Java, `updatedAt` in PHP) and filter the Admin API enrollments list by it. In Python:

```python
last_updated_at = "2026-10-08T18:04:10.250000Z"

enrollments = client.organization.academy.enrollments.list(
    updated_at_gte=last_updated_at,
    order_by="updated_at",
    order="asc",
    limit=1000,
)
```

The delta has three limits. It can include enrollments that haven't changed. It doesn't report an enrollment that leaves the list, for example when a member leaves your organization or deletes their Claude Academy data. It might also miss an enrollment when its member rejoins, or when an email address or course title changes. The endpoint requires a Claude Enterprise organization without HIPAA readiness enabled.